`sum.golang.org`, Go's checksum service, answers with a 404 error when a `limited` Claude Managed Agents (beta) sandbox asks about a module whose host is missing from Anthropic's list of well-known public module hosts. Go then can't add the module to `go.sum`. For the same modules, `proxy.golang.org` supplies only versions that it has already cached. Both limits apply to dependencies as well as to modules fetched directly. A version that `go.sum` already records avoids the 404, because it needs no checksum lookup.